# Who does what in a contract escalation: skill, approver and attorney

The escalation-flagger skill in the commercial-legal plugin of Anthropic's claude-for-legal repository routes contract issues to an approver and drafts the request. It divides the work so that the decisions stay with people. The *playbook* below is the team's record of its contract positions, and *fallbacks* are the alternatives that it documents.

| Task | The skill | The person |
|---|---|---|
| Approval | It routes the issue and approves nothing. | The approver gives the decision. |
| Options | It lays out Accept, Push back and Walk, and recommends one. | The approver chooses among them. |
| Uncertain term | It flags the question and explains its doubt. | The approver narrows it. |
| Risk that approvers skim | It escalates regardless. | The attorney adjusts playbook thresholds. |
| Sending | It drafts the message. | The lawyer reads it and sends it. |

The options are more than labels. Accept comes with one line on why the term might be okay. Push back includes proposed counter-language plus one line on how the counterparty is likely to react. Walk carries one line on whether leaving the deal is realistic given the business context.

For an uncertain term, the draft must identify the specific question that needs deciding and say why the skill could not confidently place the term inside the fallback.

The fourth row answers a tempting shortcut. Over-escalation might train approvers to skim, but the skill tells Claude not to hold back an escalation for that reason. It classes skimming as an approver-experience problem for the attorney to fix through the thresholds, and it rules out substituting the skill's own subjective call on a term it is uncertain about.